**I'm repeating the same token counting boilerplate all over my Python notebook. How would you wrap it so I can pass any text and get an int for Claude?**

A small function around the Anthropic Python SDK's `count_tokens` method does it:

```python
from anthropic import Anthropic

client = Anthropic()
def count(text: str) -> int:
    return client.messages.count_tokens(
        model="claude-opus-5-6",
        messages=[{"role": "user", "content": text}],
    ).input_tokens
```

It wraps the string in one user message, calls the Claude API's token counting endpoint, and returns the `input_tokens` value. Any string works, whether it's a literal, a file's contents or command output. The model is fixed to `claude-opus-5-6` here, so change that ID if your inference calls use a different model, as counts are model-specific.